To cut down on first-minute failures in a Zoom Video SDK web app, the advice is to run pre-join diagnostics with `probe-sdk` ahead of calling `join()`. Questions about OAuth or signatures go to the `zoom-oauth` skill and its authentication flows, and a problem under investigation should go through the 5-Minute Runbook in RUNBOOK.md before any deep debugging. All three pointers come from the `build-zoom-video-sdk-app` skill in the partner-built Zoom plugin, part of Anthropic's knowledge-work-plugins repository.